**`GetMeetingAudioController()` and `GetMeetingChatController()`**

`GetMeetingAudioController()` and `GetMeetingChatController()` are methods of the meeting service in the Zoom Meeting SDK for Windows. The first returns an `IMeetingAudioController*` and the second an `IMeetingChatController*`. They illustrate the general rule shown in the partner-built Zoom plugin's Windows skill: a feature controller, the object that operates one meeting feature, is obtained from the meeting service.

```cpp
IMeetingAudioController* audioCtrl = meetingService->GetMeetingAudioController();
IMeetingChatController* chatCtrl = meetingService->GetMeetingChatController();
```